**Role cards for a cloud account link in Anthropic's Verification Portal**

Linking a cloud account to an Anthropic organization takes authority in two places. Hand each participant the matching card.

**Card 1: the portal operator**
- *Must hold:* Admin in the Claude Console, or Owner or Primary Owner on a Claude Team or Claude Enterprise plan. Holding it in one organization is not enough when others are linked to yours in the portal; you need it in all of them.
- *Entry point:* https://portal.anthropic.com. If your Console sign-in runs through AWS or Google Cloud, use **Open Verification Portal** on the Grants or Programs page at https://platform.claude.com/settings/grants.
- *For AWS:* supply the 12-digit account ID and answer **Which kind of AWS account is this?** The commands for your admin appear under **Or use the AWS CLI**.
- *For Azure:* pass along both commands together with the directory (tenant) ID.

**Card 2: the AWS account admin**
- Runs the setup that gives Anthropic the `AnthropicVerification` role. Reading its own definition is all that this role is permitted to do.

**Card 3: the Google Cloud project owner**
- Runs the setup in the project being linked.

**Card 4: the Azure directory admin**
- Holds a Microsoft Entra role such as Cloud Application Administrator.
- Runs the first of the two Azure commands.

**Card 5: the Azure subscription owner**
- Runs the second Azure command.

A link uses Card 1 plus the cards for its cloud: Card 2 for AWS, Card 3 for Google Cloud, and Cards 4 and 5 for Azure.